**`@name` messages to a teammate**

Typing `@name` followed by a message in the lead session of a Claude Code agent team sends that message to the named teammate. If Claude Code can't write to the teammate's inbox, the failure appears as a notification, and your text stays in the prompt box so that you can send it again. The notification reads:

```text
Couldn't write to @name's inbox — message not sent. Try again.
```